Owen, an office manager, answers travel-policy questions from a copy he downloaded months ago, and he spends Fridays asking people one by one what is holding up their projects. Claude Tag, which lets a team tag Claude in workspace threads, covers both jobs once an admin connects the right tool to each channel. In a docs or policy channel with the document store connected, Claude reads the current version of the document and answers from it, quoting the section and linking to it. In the team's working channel with a ticket or project tracker connected, Claude reads the tracker and the channel discussion together and reports who is blocked, on what and for how long. Owen can post "@Claude who's blocked right now?" there in place of his Friday rounds.